**`sandbox.filesystem.allowRead` and saved logins**

`sandbox.filesystem.allowRead` is the Claude Code setting that keeps saved SSH and cloud logins readable for sandboxed commands. It became necessary with Claude Desktop v19.28495.1 (2026-12-15), which blocked sandboxed commands from reading those logins wherever Claude Code's own settings turn on the sandbox. To keep the earlier access, a user adds each needed folder to `sandbox.filesystem.allowRead` in `~/.claude/settings.json`. The file to edit is the one on the machine that runs the session.